# Delegates in the commerce-agents reference design

Anthropic's `anthropics/commerce-agents` repository contains reference implementations of two agent roles, a shopping agent and a merchant agent. In both, one model owns the conversation, and there is no router, classifier, or hand-off. When a design needs a second model call, that call takes one shape only: a `DelegateExtension`, defined in `commerce_common/delegation.py` (the full path in the repository is `commerce-common/commerce_common/delegation.py`).

**Inputs.** A delegate is given a brief and the handles held in `DelegationContext`. It never receives the conversation, and it never receives the executor, which is the component through which every tool call in the agent runs.

**Output.** The delegate hands back one result, and that result is validated against `result_model`.

**Prohibitions.** Three actions are closed to a delegate. It cannot write, it cannot present, and it cannot call a delegate, so delegation does not nest.

**Limit.** The number of delegate calls in a single turn is bounded. The function `_run_delegate` in `commerce_common/execution.py` caps them at `max_delegate_calls_per_turn`.

The two roles use the mechanism differently. `MerchantAgent` ships with one built-in delegate instance, `run_analysis`, which the commerce-merchant-operations skill covers, and it accepts further delegates through `extra_delegates`. `ShoppingAgent` registers none.

These rules are set out in the commerce-architecture skill of commerce-builder, the Claude Code plugin in the same repository, which loads when someone is designing or reviewing the structure of a shopping or merchant agent.